**Does our Claude Code marketplace allowlist reach the claude.ai website too, or only the Claude Code tool?**

It can reach both, depending on where you set it. `strictKnownMarketplaces` is the managed-only Claude Code setting that restricts which plugin marketplace sources users can add and install plugins from. Claude Code itself enforces it on marketplace add and on plugin install, update, refresh, and auto-update.

If you set the key in the claude.ai admin console, claude.ai also applies it when anyone in your organization adds a marketplace from a git repository on claude.ai. So when you want that web action covered, the admin console is the place to configure the allowlist.